A week after putting her team's Python agent on a server, a site reliability engineer has a list of complaints. A follow-up question landed on a container that knew nothing of the conversation. Idle containers piled up over the weekend. One crash erased an hour of research.

Each complaint maps to one of four jobs that every Claude Agent SDK deployment must do, as the Claude Cookbook guide "Hosting your agent" (May 22, 2026) lists them:

1. Spawn a container when work arrives.
2. Route each request to the container that owns that session, a session being one conversation.
3. Manage lifecycle by killing idle containers and restarting crashed ones.
4. Persist session transcripts so that a restart doesn't lose the conversation.

Her misdirected follow-up is a routing gap, the leftover containers are a lifecycle gap, and the erased research is a persistence gap.